`age-and-region-testing` belongs to the Proxy Mail QA plugin in the Claude marketplace. The skill tests an app's age gate, parental consent, 18+ or 21+ content and country rules. It does this with Proxy Mail QA test accounts, each of which has an exact age or a country; the ages include under 13 and teenagers.